To learn how tools, resources and prompts are defined with MCP, and how resources are accessed and prompts are used in a client, a learner can follow one sequence of Claude Academy lessons. The sequence also covers MCP clients, implementing a client and the server inspector. MCP stands for Model Context Protocol, which is the title of this module in the course "Claude with Google Cloud's Vertex AI".